Nadia, a site reliability lead, has Claude querying Datadog from her team's channels. She now wants it limited to `GET` requests, and she wonders whether she must delete the setup and start over.

The existing Datadog connector in Claude Tag can be edited. It starts with path prefixes covering Datadog's read and query routes, and an admin can restrict it further by path or method:

1. Go to **Organization settings > Claude Tag > Claude's connectors**.
2. Click the Datadog connector.
3. In the **Access from** table, open the menu on the credential's row.
4. Click **Edit**.

From there Nadia narrows the connector to `GET` only. The same **Edit** action works in the other direction: if her team later needs a Datadog route that the prefixes don't cover, that is where she allows it.